Choosing US-only inference changes capacity accounting as well as the bill. For an organization with committed throughput on the Claude API, 50,000 tokens processed with `inference_geo: "us"` draw down 55,000 tokens of committed TPM (tokens per minute), a ratio of 1.1 per token. Other pricing multipliers, such as those for prompt caching, feed into burndown rates in the same manner. The rule applies to Priority Tier commitments, and `inference_geo` itself works on Claude 4.6 and later models.